Juniper Square has a plugin listed on the Claude marketplace, at claude.com/marketplace/plugins/juniper-square. The listing describes Juniper Square as "the operating system for the private markets." According to that listing, the plugin lets users query their Juniper Square data and act on it, across investor contacts, fund offerings, positions, subscriptions, documents and more.